A debate-practice platform keeps separate Anthropic workspaces for its web, mobile and classroom editions. A developer is building one internal viewer that opens a flagged message no matter which edition it came from, and he assumes he can set up the access himself.

The fitting permission is `flagged_messages:read`, an `oauth_scope` value for a Workload Identity Federation rule, which exchanges an identity provider's JWT for a short-lived Anthropic token. The scope grants the Safety Cases API endpoint that reads a flagged message from any workspace in the organization.

He will need an organization admin's help, because three requirements apply:

- The rule's service account must hold the `admin` organization role.
- An organization admin has to create the rule in the Claude Console.
- Editing the rule, or changing its issuer's signing keys, is reserved for an organization admin.